**Q: Yesterday my remote Bedrock session in Claude Desktop worked, and today every turn fails. The profile on the SSH host uses single sign-on. Shouldn't the app refresh it?**

Claude Desktop can't do that for a host profile. It can neither sign in to AWS on the SSH host nor renew a sign-in made there, so once that sign-in expires, turns fail until you sign in on the host again.

Open a terminal on the host and sign in to AWS from there. Single sign-on needs version 2 of the AWS CLI installed on the host. This applies to Claude Desktop SSH remote sessions on Amazon Bedrock that sign in with the host's named AWS profile, which requires Claude Desktop 7.37095.0 or later and a Linux or macOS host.